A Leveraged Buyout (LBO) model has to update when its inputs change, which is why each calculation must live in the workbook as an Excel formula. With openpyxl that means writing the formula string `cell.value = "=B5*B6"` and not a result worked out in Python, such as `cell.value = 1250`. A related rule says never to type a number that should be drawn from another cell; the formula references that cell instead. Both rules are core principles that Claude is given in lbo-model, a skill in the model-builder plugin of Anthropic's anthropics/financial-services repository.